When a skill or a code execution run on the Claude API produces media, the copy you fetch through the Files API has a signed credential with it. This covers image, video and audio outputs in supported types, as long as Claude produced them with the code execution tool, a condition that includes files created by skills. The credentials are called C2PA Content Credentials.